**Avoiding a doubled or missing week of pay**

If the pay period is set incorrectly, someone is paid twice for a week or not paid for it at all, and periods that cross the end of a month make the error easy to commit. To prevent it, the period's start date, end date and pay date are settled first, along with the roster: mid-period hires, terminated staff and people on leave. This check is the opening step of payroll-prep in Anthropic's small-business plugin.